`course_id` and `course_title` name the course in a Claude Academy enrollment, the record of one member in one course that the Admin API lists for Claude Enterprise organizations without HIPAA readiness enabled. Three timestamps accompany them: `created_at`, `updated_at` and `badge_issued_at`. The `status` field is an object with its own `type`. This excerpt shows a finished course:

```json
{
  "course_id": "acco_tk9do23ky8ac",
  "course_title": "Claude Code 101",
  "status": {"type": "completed", "completed_at": "2026-10-08T18:04:00Z"},
  "created_at": "2026-10-03T16:20:00Z",
  "updated_at": "2026-10-08T18:04:10.250000Z",
  "badge_issued_at": "2026-10-08T18:04:10Z"
}
```